**Will Claude Code just stop when my conversation gets too long?**

*I'm new to this and I'm a few hours into a refactor. I'm worried I'll hit some limit and lose the session. Do I have to do something before that happens?*

You don't have to. As the conversation approaches the auto-compact window, the fill level of the context window at which automatic compaction triggers, Claude Code compacts it for you, and the session carries on. The context window is everything Claude knows about your session: instructions, files it read, and its own replies. Compacting swaps the conversation history for a structured summary so it fits again. This automatic pass works the same way as typing `/compact` yourself, and most startup content, such as the project-root CLAUDE.md, reloads automatically afterward.